A university's IT security lead notices that staff with campus email addresses have suddenly stopped being able to set up their own separate Claude organizations. Two months ago they could. She wants to know when that rule came into force and whether anyone has switched it off since.

The Compliance API activity feed answers this. Calling `GET /v1/compliance/activities` with the filter `activity_types[]=org_creation_blocked` returns the matching records. Each one may carry an optional `reason` field. The value "blocked" marks the point when the organization began preventing users whose email address is at one of its verified domains from creating new organizations. The value "unblocked" marks the point when it stopped doing so. Both directions share the single type `org_creation_blocked`, so she has to read `reason` to tell them apart. The field can also be null.